When Claude for M365 in Excel, PowerPoint, Word, or Outlook authenticates against Amazon Bedrock, Google Cloud Vertex AI, Microsoft Foundry, or a gateway, it is a direct-provider deployment, and three keys describe its OpenTelemetry collector. The HTTPS base URL, which loses one trailing slash if present, goes in `otlp_endpoint`. Optional authentication headers, written as `key1=value1,key2=value2`, go in `otlp_headers`. Optional labels for the resource of each span and log record, in the same pair format, go in `otlp_resource_attributes`.